The Amazon Location Service plugin in the Claude plugin marketplace emphasizes best practices when it guides developers through geospatial features, and its listing gives two examples. One is using resourceless operations, which is meant to reduce deployment complexity. The other is using the bundled JavaScript client, which is meant to simplify web integration.